**Keeping model requests on a private endpoint after a console sign-in**

An administrator may find that Claude Code sends requests to the cloud provider's default address, even though the computer's managed settings name a VPC endpoint. This happens because the connection defined in the Enterprise Admin Console replaces a private address set locally, and a blank base URL field leaves only the default. The fix is made in the console: copy the private address into the provider's base URL field on the **Connection** page. For the address held in `ANTHROPIC_BEDROCK_BASE_URL`, that field is **Bedrock base URL**. Claude Code and Claude Desktop then share that address.